**Q: GC AI plugin for Claude: what's included?**

The Claude marketplace listing for the GC AI plugin shows one connector and four other components. The connector is named Gc AI, and it connects to app.gc.ai. The other four are:

- `ask`, for legal questions grounded in the user's GC AI knowledge base
- `organize-matter`, for grouping documents into a GC AI project, called a matter
- `review-document`, for reviewing documents against a GC AI playbook and summarizing the findings
- `gc-ai-analyst`, for autonomously running a complete GC AI legal task end to end and reporting back with cited findings